**Do I have to find and add the incident.io MCP server separately before the incident.io plugin for Claude will work?**

No. The incident.io plugin for Claude bundles the official incident.io MCP server, so the server comes as part of the plugin along with its skills. The step left to you is authentication: the bundled server uses OAuth on first use. The listing on claude.com puts it in one sentence: "Bundles the official incident.io MCP server (OAuth on first use)." Expect the OAuth step the first time the server is used, for example when you first ask Claude to look up an incident or check an on-call schedule.